**Q: Brand new to Claude here. How do I set up a project? I can't find the button.**

Start by hovering over the left side of your Claude account and clicking "Projects." You can also skip the menu and go straight to claude.ai/projects. On that page, the "+ New Project" button is in the upper right corner. Click it, then give the project a name and a description. Claude won't have access to those two details.

Team and Enterprise users also choose visibility settings at this point, and Enterprise users whose organization requires project tags (beta) set a value for each required tag. After setup is finished, you can start chats with Claude inside the project.